Reading a Terraform plan for a sales-coaching product on Claude, a reviewer questions why so many IAM roles appear for Anthropic when the team intends to store only some kinds of data.

Every Enterprise Frontier Safeguards (EFS) bucket setup includes all seven roles whether they are used or not: ingest, read, maintenance, media-erasure, verify, transcripts and review. Having them in place means that deciding later what the bucket should keep requires no update to the setup.

The two roles the reviewer asks about are narrow. The transcripts role writes under `transcripts/` and lists and permanently deletes there, yet it cannot read a transcript. The review role cannot read transcripts either, and it cannot write, change or delete the company's responses. A source identity names the job of each Anthropic session, and in the review role only `anthropic-efs-review-removal` can delete; its S3 actions are limited to listing versions and deleting.